**Q: I've been starting Claude Code with `--remote-control`, and Code Mode says it doesn't work in background jobs. I've also seen that message in a teammate's split pane. Same problem?**

The message is the same, but the two cases have separate fixes. Code Mode is Claude Code's experimental feature in which Claude makes tool calls by writing JavaScript.

For your own session, `it doesn't work in background jobs` is solved by starting in the foreground and leaving off `--remote-control`. Remote Control is one of the features you can't use with Code Mode, and a Code Mode session can't be turned into a background session either.

When the reason shows up in a teammate's split pane, switch to the in-process display mode, which lets teammates run in Code Mode.